**Inclusive or exclusive? I'm re-reading the Compliance API Activity Feed from `attested_at` because a Security posture result shows an attestation we never stored.**

Inclusive, but start there only if you have stored no activity for that security control. If you hold any, read again from the newest stored one.

This case is row 10 of the daily check's decision table: the endpoint's response has an attestation, and your SIEM has no activity for the control or only older ones. `attested_at` has two more uses here. The 15 days that you wait before storing and flagging a placeholder (the stand-in for the missing activity) count from it, although a first run stores the placeholder at once without review. The placeholder's key is the control plus `attested_at`.